**Opening Claude Code on a particular project**

To work on a codebase with Claude Code from the terminal, begin in that project's directory; any project directory will do. The session is ready when a prompt shows up beneath the working directory, the current model and the version. Two lines get there, with the placeholder path swapped for the real one, and the second is the command named `claude`:

```bash
cd /path/to/your/project
claude
```